**Where to send a customer who asks to disconnect or cap an app**

Customers who look inside a developer's product for a way to stop or limit billing need to be pointed to Anthropic's pages. Someone with the Admin or Billing role clicks the app, chooses **Unlink** and confirms, or picks **Set spend cap** or **Edit spend cap** to limit it. The month's cost for the app is shown there as well. For the Linked billing beta on Claude Platform, that place is the Claude Console's Linked platforms page at https://platform.claude.com/keys/linked-platforms.